The Melon plugin for Claude, listed in the Claude marketplace, describes three main capabilities. First, users can browse detailed information about artists, albums and tracks. Second, they can search for songs and playlists with the help of Melon charts and trending keywords. Third, the plugin gives personalized recommendations, which it bases on the songs a user loves and listens to most. The listing states that the service is currently available in Korean only.